When customers of an online furniture shop finish a video consultation, the shop owner wants them sent to a page that thanks them and shows the pieces they discussed. Her developer runs the meetings through Client View, the full-page interface of the Zoom Meeting SDK for Web.

The setting that does this is `leaveUrl`, the URL to redirect to after leaving the meeting. According to the `zoom-meeting-sdk-web` skill in the Zoom plugin of Anthropic's knowledge-work-plugins repository, `leaveUrl` is the required option of `ZoomMtg.init()`. The same call also accepts `success` and `error` callback functions, which tell the page whether setup worked:

```javascript
ZoomMtg.init({
  leaveUrl: 'https://yoursite.com/meeting-ended',
  success: () => {
    // call ZoomMtg.join() here
  },
  error: (err) => {
    console.error('Init error:', err);
  }
});
```

The developer replaces the sample address with the shop's thank-you page.